# Yes-or-no path to the right Claude credential

Answer these in order for one piece of code at a time, and stop at the first yes. The path is meant for code leaving a legacy workspace key, a Developer API key that acts as no one. Claude Platform offers three successors to such a key, and where the code runs determines the pick. The first question removes a special case.

**1. Does the code use Claude Platform on AWS?**
Yes: go to the AWS Console and create the key there. Claude Platform on AWS uses its own keys.

**2. Is it a workload with an identity provider?**
Yes: use Workload Identity Federation.

**3. Do you run it on your own computer?**
Yes: use CLI sign-in. A cURL request made this way carries the header below:

```
Authorization: Bearer $(ant auth print-credentials --access-token)
```

**4. Three noes?**
Code that reaches this point is what personal and service account keys are for. Take a personal key for a tool that only you run, and a service account key for a shared or unattended workload. One more question then sets the scope.

**5. Does the integration need more than one workspace?**
No: scope the new key to the workspace that the old key belonged to. Requests can leave out the `anthropic-workspace-id` header, and if they send it, it must name the key's own workspace.
Yes: scope the key to the organization, and send `anthropic-workspace-id` with a workspace ID on each Claude API request.